Claude Platform on AWS exposes the Claude API, with paths of the form `/v1/{endpoint}`, at `aws-external-anthropic.{region}.api.aws`. The two Amazon Bedrock integrations use other hosts and formats. On `bedrock-mantle.{region}.api.aws`, the `bedrock-mantle` integration offers the Messages API at `/anthropic/v1/messages`. On `bedrock-runtime.{region}.amazonaws.com`, the `bedrock-runtime` integration offers Bedrock Converse and InvokeModel.